Within Anthropic's anthropics/healthcare repository, the procedure-coding skill tells Claude what to do with a billable service it abstracted from the note but could not code. Two conditions trigger the rule together: the lookup results contain no matching code, and Claude cannot confidently propose one. When both hold, the skill's instruction is to "omit it rather than guessing," so the service gets no line in the final list of claim codes.